Ranking causes in a preserved-thinking migration uses two keys in a fixed order. A cause is a kind of edit to already-sent Claude API content that makes replayed `thinking` blocks invalid on models such as Claude Fable 5.1. The first key is the severity tier, a scale from 0 (fine, not an edit) to 4 (stop). The second key, the amount of reasoning the cause loses, orders only causes that share a tier.